An internal client library at a furniture retailer catches a certain 400 error from the Claude API, repairs the request, retries and hands back a normal answer. The showroom assistant team using it sees nothing unusual.

That error comes from the prefix check. On Claude models with preserved thinking, Claude Opus 5.5 among them, a changed system prompt, tool list or earlier message can invalidate the thinking that follows. The library's retry rescued one request, but it did not clean up the conversation: the team's history still holds the change that triggered the failure.

So a library, proxy or gateway that recovers for a caller should tell the caller that it did. Silent recovery amounts to hiding the 400 error, which such code should not do, especially when its own rewrites may be changes the caller cannot see or fix.